A lab manager keeps five test tasks in a document. Each time he wants to check how Claude handles them, he copies them over one by one, compares the replies with his notes, and fills in a spreadsheet by hand.

Saving the set as a skill removes that routine. In Claude Academy's beta course "AI Fluency for Scientists," learners ask Claude to save their five-item personal benchmark as a skill, from the same chat where the benchmark was drafted. After that, typing this phrase in any chat runs it:

```
run my benchmark
```

The skill is set up so that Claude answers all five items, grades each one, and returns a table of pass or fail with the reason for each grade. The inputs and passing criteria are stored in the skill, so he no longer pastes anything.